# Before and after: setup, logs and cleanup in Claude Code 2.1.326

Claude Code 2.1.326 (November 16, 2026) changed what happens on a machine at four points, from the first launch to the removal of a plugin.

| Stage | Earlier versions | Version 2.1.326 |
|---|---|---|
| First-run setup | Dark mode was preselected | "Auto (match terminal)" was preselected |
| Remote Control under `--verbose` | Session debug logs went elsewhere | Logs went to `~/.claude/child-logs/` |
| Quitting agent view after `←` in an empty conversation | The session ran for 5 more minutes | The session ended |
| Plugin uninstall | Files extracted from MCP bundles were not deleted | They were deleted, with one exception |

Some rows carry conditions that the table cannot hold.

The theme change concerned only which option first-run setup preselects.

The log folder applies to the session debug logs of Remote Control, the feature that connects a session to your phone or browser, and specifically to the logs written under `--verbose`.

For agent view, the session ended when two things were both true. You had pressed `←` in an empty conversation, and you then quit in one of three ways: Ctrl+C twice, Ctrl+D twice, or `/exit`.

For plugins, the deleted files were those extracted from the plugin's MCP bundles, which have the extension `.mcpb` or `.dxt`. If another plugin used the same bundle, the uninstall left the extracted files in place.